**A colleague told me API-key headers on Claude custom connectors are an Enterprise-only thing. Some of our users are on Free and Pro. Is she right?**

She's mistaken. Request header authentication, the `static_headers` type, is open to people on the Free, Pro, Max, Ultra, Team, and Enterprise plans. It is meant for remote MCP servers that check a fixed API key or token instead of running OAuth. Your Free and Pro users are therefore covered: whoever adds your server to Claude as a custom connector supplies the credential one time, and Claude includes it in a request header with each call it makes to the server.